**axt-verify exit code 2: meaning?**

Status `2` signals a usage or configuration error in `axt-verify`, Anthropic's verifier for the Access Transparency transparency log (beta). There are four causes:

- A flag is missing or malformed.
- `ANTHROPIC_COMPLIANCE_ACCESS_KEY` is not set. The tool reads your Compliance Access Key only from this environment variable.
- The API answers `401` or `403` to the key before any checkpoint, the log's signed statement of its contents, has verified.
- The state file is unreadable or belongs to another origin. The origin is the log's identifying string, `axt.anthropic.com/<your organization UUID>`.

Compare your setup with a complete invocation:

```bash
export ANTHROPIC_COMPLIANCE_ACCESS_KEY="<your Compliance Access Key>"
axt-verify --org 25f6429a-3293-49bf-afed-cb312911554b \
  --state /var/lib/axt-verify/25f6429a-3293-49bf-afed-cb312911554b.state \
  run
```